**Q: Our credential helper script is set up in Claude Desktop on 3P. I assumed its timing was fixed. Can I tune it at all?**

You can. Claude Desktop on 3P (third-party) has three managed-configuration keys for the timing and refresh of the credential helper, the script set with `inferenceCredentialHelper`:

- `inferenceCredentialHelperTtlSec` is Helper script TTL (time to live) in the app.
- `inferenceCredentialHelperTimeoutSec` is Credential helper timeout.
- `inferenceCredentialHelperSilentRefreshEnabled` is Re-run helper for silent refresh.

The TTL and the timeout are two different keys with similar spellings, so confirm which one you are editing. All three belong to the Connection category, and each carries the Admin Console badge that marks it as also working with that kind of deployment.